"Maximum pages per request" is the cap in Claude's PDF support on how many pages one request can carry. Its value is 600, falling to 100 when the request's context window is under 1M tokens. The count applies to the entire request payload, not to each file separately. Dense PDFs, meaning those with many small-font pages, complex tables, or heavy graphics, can fill the context window before the cap is reached.